**My Create Agent response on Bedrock has more in `tools` than I sent, yet the memory `configs` list is empty. Did something go wrong?**

Both are expected. Claude Managed Agents on Amazon Bedrock (beta) returns the agent's `tools` array with every default filled in, so settings you omitted appear in the response. The `configs` array of the `memory_toolset_20261030` entry lists only the per-tool entries your request sent, in the order you sent them, and it is empty if you sent none. An empty `configs` does not mean the memory tools are disabled. The settings that apply to tools without their own entry are in the resolved `default_config` of the same toolset.